The RBAC Group default Claude Code managed settings are a fallback configuration in Anthropic's beta organization API. They apply in `rbac_groups` mode, and they go to members who belong to no RBAC Group listed in `rbac_group_order`. Both conditions are part of the definition: the mode is `rbac_groups`, and the member is outside every group named in that order. These default settings are read and written at the path `/v1/organizations/claude_code/managed_settings/rbac_group_default`.